**Worked example: closing a bill without a transaction hash**

Suppose a user of the TRES Finance plugin for Claude Code wants to close "the bill for Acme last week" against a blockchain transaction, and the organization has a single ERP (enterprise resource planning system) connected. This is the path that the tres-invoice-bill-matching skill lays out for Claude.

The session opens with a call to `get_viewer` and the message "You're connected to {orgName}." If the user holds the wrong token, this announcement makes the mistake recoverable.

Next comes the ERP check. With exactly one connection, the skill uses it implicitly and names the company and app. Several connections would prompt a question about which to use, because each ERP has a separate invoice and bill store. With none, the user would be pointed to https://app.tres.finance/settings/integrations and the flow would stop.

The user's wording is loose, which is acceptable: the `freeText` filter on the `erpInvoices` and `erpBills` queries handles such references. Since no hash was given, Claude is told always to ask for the transaction date or an approximate range, because ledger volume is high and date is, in the skill's words, "the single most useful filter for narrowing candidates". Claude also offers: "If you happen to have the tx hash, paste it now — it pins the match exactly."

Once the user has picked a match, nothing is written yet. A summary table shows Transaction, Invoice/Bill, Payment Account, Fiat alignment and Sync, followed by "Apply these changes?" Only a clear yes allows the mutation, meaning the GraphQL operation that changes data.

After success, the skill asks "Match another?" and returns to Step 2 to identify the next input. The ERP's `id`, `integratedApp` and `companyName` stay cached, so the ERP check is not repeated in that session.